A finance analyst at a print shop is listing which pieces of the company's Claude setup deal with earnings, cash movement and comparisons to other businesses. She needs the exact names.

The "[Retiring] Intuit QuickBooks" connector lists these analysis and benchmarking tools:

- `profit-loss-generator`
- `cash-flow-generator`
- `benchmarking-against-industry`
- `profit-loss-quickbooks-account`
- `cash-flow-quickbooks-account`
- `benchmarking-quickbooks-account`
- `industry-recommendation`

Profit and loss, cash flow and benchmarking each appear twice among the names, once with the ending `-quickbooks-account` and once without it. All seven names are written in lowercase with hyphens.

Her inventory is useful because the connector is retiring. It will stop working in January 2027, and users are told to connect "Intuit QuickBooks" and then migrate their automations and skills.